**No store message after a Kubernetes values change**

You applied new server values to enable the preview Files API on self-hosted Claude Managed Agents in Kubernetes, and you see no success message and no failure message about storage. Each server tests its file store as it starts, so the next step is to read the logs and confirm that startup happened. The search that surfaces those messages selects servers by the `anthropic.com/role=server` label in the `cma-server` namespace:

```bash
kubectl -n cma-server logs -l anthropic.com/role=server --tail=-1 | grep 'file store'
```